**Claude Docs export formats?**

There are six: Word, PDF, Markdown, HTML, plain text and Google Docs. To export a doc in Claude Docs, click Export and then pick the format you want from those options. A person who wants a PDF of a doc, for example, clicks Export and selects PDF. Since the update of December 2, 2026, the people a doc is shared with can take these steps for most shared docs as well, whether they are viewers, commenters, editors or invitees from outside the organization.